A university's AI policy owner suspects that the document he maintains has fallen behind. Assessments and supplier reviews keep piling up, and now a department has asked whether it may start using AI in a way nobody has tried there before.

The `policy-monitor` skill in AI Governance Legal, a plugin in the Claude marketplace, keeps the AI policy current with practice, and it works in two ways. One is a weekly sweep of saved AI impact assessments (AIAs), triage results and vendor reviews. The sweep looks for policy drift, meaning places where policy and practice have moved apart. The other is a direct query about a proposed new AI practice.

The weekly sweep addresses his suspicion about the accumulated work. For the department's question, he puts the proposed practice to `policy-monitor` as a direct query.